**Q: I'm new to this, but I figured Biomni picked Claude purely for its coding skills, with the biology knowledge playing no part. Was that the case?**

Biology knowledge was a deciding factor. Huang of the Biomni team, quoted in Anthropic's case study on the Stanford-built biomedical agent, explained: "When we tested identical tasks across different models, Claude showed superior understanding of biological concepts." Huang added: "It clearly has extensive biological knowledge embedded in its training." The case study lists this understanding of biology first among the three factors behind the choice of Claude. Coding ability did come up, as one of the areas where Huang said Claude performed best on the team's benchmarks. These are Huang's observations from the team's tests, and no Claude version is given for them.